**Briefing: Product Announcements at Code w/ Claude SF 2026**

Anthropic announced two kinds of product changes at Code w/ Claude, its annual developer conference, in San Francisco. The status given here follows Anthropic's recap of May 12, 2026.

**Higher limits.** Rate limits on Claude Code were doubled, and API limits for Claude Opus were raised. The stated purpose was to let developers, startups, and enterprises build more reliably at scale. Both changes were already live when the recap appeared.

**New agent features.** Claude Managed Agents, on the Claude Platform, gained four capabilities meant to help teams build and deploy cloud-hosted agents at scale: dreaming, multiagent orchestration, outcomes, and webhooks. The recap listed all four as available to all developers.

- *Dreaming* runs on a schedule. It looks back over past agent sessions, surfaces patterns, and curates memory so that agents get better between runs. Recurring mistakes, shared workflows, and team preferences end up in a more useful memory store.
- *Multiagent orchestration* gives a lead agent the ability to hand work to specialist subagents. They run in parallel on a shared filesystem, and each has its own model, prompt, and tools. Developers can trace the entire flow in the Claude Console.
- *Outcomes* check an agent's output against a developer's rubric and send the agent back to revise. Anthropic reported that, on its internal benchmarks, outcomes raised task success by up to 10 points on the hardest problems.
- *Webhooks* notify the developer when an agent with a defined outcome is done.